**New customer-billed requests have stopped: what brings them back**

New requests that bill a linked customer can be shut off by one action, and two things have to follow before they work again. The customer has to approve your app once more, and you have to exchange the code of that new approval. The action that starts this gap is unlinking, in Linked billing, which belongs to the Claude Platform OAuth beta. Plan for the gap before you use **Unlink** in the Claude Console or send a revocation request.